A supplier's catalog is on the fetch tool's allowlist, the environment permits its host, and still a bakery's ingredient-sourcing agent cannot open it. Nothing in the agent's configuration changed.

The cause may sit at the organization level. On the **Capabilities** page of the Claude Console (https://platform.claude.com/settings/capabilities), an administrator can turn off web search or web fetch, or restrict their domains. Those choices also apply in Claude Managed Agents (beta) sessions.

If the administrator set domain restrictions, a fetched URL or search result has to pass both the organization's restrictions and the tool's own domain lists. An `allowed_domains` entry on the tool cannot override the organization. If the administrator turned `web_fetch` off, each call returns an error result to the agent, and the session keeps running.

The developer should ask the administrator whether the tool is on and whether the supplier's domain passes.